No identifiable information is sent to any external machine learning service, and no public large language model (LLM) inference takes place while a student session is running. Both claims come from Chief AI Scientist Ran Liu, who also said, "We are fully FERPA-compliant and committed to protecting student data." Liu was describing Amira, the reading technology from Amira Learning, in Anthropic's case study on the company's use of Claude.